**Q: My understanding is that with Anthropic's returns-analysis skill, exit EBITDA gets derived from the growth assumptions. Correct?**

Yes. In the returns-analysis skill from the anthropics/financial-services repository, exit EBITDA is listed as "calculated from growth assumptions". The other two exit inputs are the hold period in years and the exit multiple, stated as enterprise value over EBITDA (EV / EBITDA).

The operating assumptions that the skill tells Claude to gather for the private equity deal are annual revenue growth rate, EBITDA margin trajectory, capex (capital expenditure) as a percentage of revenue, working capital changes and the debt paydown schedule. Claude is instructed to ask for these inputs or to extract them from prior analysis.